**I've seen `api-eu.zoom.us` in someone's code. I assume Zoom's other regional API hosts are named the same way?**

They are. The Zoom plugin's `build-zoom-rest-api-app` skill (anthropics/knowledge-work-plugins) lists eight regional base URLs for the Zoom REST API, all following the pattern `https://api-<region>.zoom.us/v2`:

- Australia: `https://api-au.zoom.us/v2`
- Canada: `https://api-ca.zoom.us/v2`
- European Union: `https://api-eu.zoom.us/v2`
- India: `https://api-in.zoom.us/v2`
- Saudi Arabia: `https://api-sa.zoom.us/v2`
- Singapore: `https://api-sg.zoom.us/v2`
- United Kingdom: `https://api-uk.zoom.us/v2`
- United States: `https://api-us.zoom.us/v2`

The United Kingdom has its own host, separate from the European Union's. The global default, `https://api.zoom.us/v2`, carries no region code in its hostname.